An IT administrator troubleshooting Claude Desktop with Claude for Government can turn to the app's log when a problem matches no known message. A Windows device keeps it at `%LOCALAPPDATA%\Claude-3p\logs\main.log`, and a Mac keeps it at `~/Library/Logs/Claude-3p/main.log`. On Linux the location changes with setup: `~/.config/Claude/logs/main.log` before the app has been configured, and `~/.config/Claude-3p/logs/main.log` after. The file is named `main.log` on all three platforms.